**Q: I've got an authorization code from Zoom and my verifier. Before I debug my app code, can I try swapping them for tokens from the terminal?**

You can, and the Zoom plugin's PKCE (Proof Key for Code Exchange) guide tests the token exchange this way. Send a curl POST to `https://zoom.us/oauth/token` with `Content-Type: application/x-www-form-urlencoded` and an `Authorization: Basic` header holding the base64 of `CLIENT_ID:CLIENT_SECRET`. The form fields are `grant_type=authorization_code`, `code`, `redirect_uri` and `code_verifier`, the random string your app generated before authorization:

```bash
curl -X POST https://zoom.us/oauth/token \
  -H "Authorization: Basic $(echo -n 'CLIENT_ID:CLIENT_SECRET' | base64)" \
  -H "Content-Type: application/x-www-form-urlencoded" \
  -d "grant_type=authorization_code" \
  -d "code=YOUR_AUTH_CODE" \
  -d "redirect_uri=YOUR_REDIRECT_URI" \
  -d "code_verifier=YOUR_CODE_VERIFIER"
```

A successful exchange should return an `access_token` and a `refresh_token`, among other fields.